To avoid configuring Claude Code telemetry machine by machine, and to tie usage data to verified identities, an organization on Google Cloud can route it through the Claude apps gateway. Developers sign in through the organization's identity provider (IdP), and once a telemetry destination is set on the gateway, telemetry is switched on for everyone signed in. The email address and IdP groups attached to every export come from that sign-in rather than from client-side settings.